**Q: I want to change one detail on a customer's user profile. I figure I have to resend every field or the missing ones get wiped. Correct?**

No. In the beta User Profiles API on platform.claude.com, Update User Profile leaves the fields that you don't send as they are, so you can send only the details you want changed. The endpoint uses `POST` on the profile's own path:

```
POST /v1/user_profiles/{user_profile_id}
```

Here `{user_profile_id}` identifies the user profile, which is the record of an end customer that your platform registered. The same method without an ID, `POST /v1/user_profiles`, is a different operation: it creates a profile for an end customer.